`message.type` tells a TypeScript Claude Agent SDK task tracker how to route each message from `query()`. An `"assistant"` message is scanned for `tool_use` blocks in `message.message.content`. A `"user"` message is handled only when its content is an array, and each `tool_result` block is passed along with `message.tool_use_result`, the tool's structured output. `handleToolUse` and `handleToolResult` below are the application's own functions.

```typescript
for await (const message of query({
  prompt,
  options: { maxTurns: 20, permissionMode: "acceptEdits", env: { ...process.env, CLAUDE_CODE_ENABLE_TODO_TOOLS: "1" } },
})) {
  if (message.type === "assistant") {
    for (const block of message.message.content) {
      if (block.type === "tool_use") handleToolUse(block);
    }
  }
  if (message.type === "user" && Array.isArray(message.message.content)) {
    for (const block of message.message.content) {
      if (block.type === "tool_result") handleToolResult(block, message.tool_use_result);
    }
  }
}
```